**Searching for "threads" on Claude Platform turns up two things. Which is the one for plain Messages API calls?**

You want message threads. They belong to the Messages API, are in beta, and work through the `thread` request parameter together with the header `message-threads-2026-08-12`. A message thread keeps a conversation on the server for a short time, which lets each later request carry only the new messages and the previous response's `id`. The other result, session threads, is part of Claude Managed Agents. The two share a word but are different features, so check which product a guide or code sample is about before you apply it.